The `command` hook is a lifecycle hook for Claude Code self-hosted environments, which run cloud sessions on your own infrastructure and are in public beta on Team and Enterprise plans. It runs after checkout every time a session starts or resumes, and it takes the place of the runner's built-in child spawn. Its environment is the same one a wrapper script gets. The hook should finish by using `exec` to become `"$CLAUDE_RUNNER_CLAUDE_BIN"`, the runner's own binary. A `claude` found through PATH is the wrong target, because launching it defeats version pinning.